A two-person marketing agency wants software that turns a topic into a short posted video. Their developer, Samuel, started sketching one giant function that does everything, then realized it could make only one kind of video.

A Claude agent with a few reasonably abstract tools fits better. An agent is Claude given a goal and tools that it combines by itself. Claude Academy's course on Claude with Google Cloud's Vertex AI suggests four tools that such a social media video agent might include:

- `bash` provides access to FFMPEG, which stitches images and sound into video.
- `generate_image` creates images from text prompts.
- `text_to_speech` converts text to audio.
- `post_media` publishes content to social media.

These are example tools that Samuel would supply to the agent. Claude then combines them for a request such as "Create and post a video on Python programming".